Website research in the smb-onboard skill of Anthropic's Small Business plugin extracts, among other fields, three basic facts about the business. The first is what it actually sells, which feeds the business context and is sharper than a one-line description from the owner alone. The second is who it sells to (consumer, business, both, or a specific niche), used by every skill that drafts customer-facing copy. The third is its service area or locations, used by local-service and retail skills.